Pass or fail: those were the only two states in a furniture retailer's job table for an agent that assembles product catalogs. Jobs that a merchandiser stopped, or that ran out of review rounds, ended up mislabeled.

A Claude Managed Agents (beta) outcome is a task plus rubric, sent as `user.define_outcome` and scored by a separate grader. The `result` field of each `span.outcome_evaluation_end` event takes one of five values: `satisfied`, `needs_revision`, `max_iterations_reached`, `failed` or `interrupted`. The table needs a state for each. In Python, with the event's JSON as a dictionary:

```python
STATUS = {
    "satisfied": "approved",
    "needs_revision": "agent is revising",
    "max_iterations_reached": "out of review rounds",
    "failed": "rubric does not match the task",
    "interrupted": "stopped",
}
status = STATUS[event["result"]]
```

Only `needs_revision` starts another iteration, and the other four are terminal for the outcome. After `max_iterations_reached`, the agent may still run one final revision before the session goes `idle`.